**Effect of a leftover sandbox mask file on Claude Code settings**

A leftover sandbox mask file is a 0-byte read-only placeholder that a Claude Code session left at a write-deny path, on Linux or WSL2 with sandboxing and filesystem isolation on. When it sits where a settings file belongs, such as `.claude/settings.local.json`, choosing "Yes, and don't ask again" fails to save. Restarting doesn't fix the problem, because the sandbox binds the file read-only again on every start.